**Breaking change to an MCP extension**

A breaking change, as SEP-2133 (created 2025-01-21) defined it for Model Context Protocol (MCP) extensions, is any modification that would cause existing compliant implementations to fail or behave incorrectly. That includes removing or renaming fields, changing field types, altering the semantics of existing behavior and adding new required fields. Such a change MUST use a new extension identifier, for example:

```
io.modelcontextprotocol/oauth-client-credentials-v2
```

SEP-2133 is a Final historical record, and the current MCP specification is authoritative.